The provider behind a marathon-coaching agent's workout data has moved its OAuth token address. The developer cannot edit the stored value, and she wonders whether a second login for the same server address would collide with the first.

Her runners' logins are credentials in Claude Managed Agents vaults (beta, header `managed-agents-2026-04-01`), where a vault groups one end user's credentials. The `token_endpoint` field is structural and locked after creation, so the route is to archive the credential and create a new one:

```
POST /v1/vaults/{id}/credentials/{cred_id}/archive
```

Archiving purges the secret and frees the credential's key for a replacement. The key is `mcp_server_url` for an MCP credential, or `secret_name`. The archived record keeps showing that key, which is expected: it stays visible, yet the new credential can take it.